To get better results from automated code changes, Spotify began having a large language model act as judge, checking whether the output matched what was intended, and it started breaking each problem into smaller parts. Many rounds of iteration and many internal hacks followed, according to Spotify's Niklas Gustavsson, who recounted the history to Boris Cherny on Office Hours. When Spotify pulled those efforts together, the first result ran on homegrown components and did not use Claude. That consolidated system became what the company now calls Honk.